A ruling on the merits, a newly surfaced key document or new facts get logged as Substantive. A served subpoena, depositions taken, or a production going out or coming in belong under Discovery. Hearings held, orders issued, deadlines set and motions filed or received count as Procedural. These groupings come from the event-type categories of the `matter-update` skill in the claude-for-legal repository's litigation-legal plugin.